**I assume we have to roll out Claude Code to everyone before we can use Claude Ship?**

That assumption is mistaken. Using Claude Ship does not require using Claude Code. The two Anthropic products cover different stages of development. Claude Code helps a developer write code. Claude Ship starts its work later, after a pull request has been opened on GitHub, and it runs in the repos where it has been turned on. A team can therefore adopt Claude Ship for its pull requests without its developers using Claude Code at all.